Two former classmates compare notes after setting up the same tool. One is a senior associate at a large firm, and the other is a lawyer in a manufacturer's legal department. They were asked different things about who decides, and they want to know why.

Both ran `/regulatory-legal:cold-start-interview`, the setup skill of the Regulatory Counsel plugin in Anthropic's claude-for-legal repository. It asks for the practice setting and uses the answer to shape the gap-response process and the escalation entries in the practice profile.

The associate chose "Midsize / large firm," so the skill's questions cover the approval chain, billing thresholds, and who signs off above the user. The department lawyer chose "In-house," so the questions cover the escalation matrix, who the GC/CLO (general counsel or chief legal officer) is, and when something goes to the business.